A language-school tutoring bot's team logs its Claude traffic through a proxy, so every developer's shell exports `ANTHROPIC_BASE_URL`. One developer is handing back a loaner MacBook and wants to sign out without passing his tokens through that proxy.

Starting with `ant` 2.9.0, `ant auth logout` in the Claude API's CLI does two things: it deletes the active profile's tokens and revokes them. Revocation goes to the profile's saved `base_url`, or, if there is none, to `ANTHROPIC_BASE_URL`. A proxy or gateway named in that variable would therefore receive the tokens. He removes the variable for this one command:

```sh
env -u ANTHROPIC_BASE_URL ant auth logout
```

PowerShell has no `env`. There the equivalent is `$env:ANTHROPIC_BASE_URL = $null; ant auth logout`, run in a new window because it clears the variable in that window.